Managing the rules of a feature flag from Claude involves six operations, each with a tool of its own. Rules are created with `fe_create_feature_flag_rules_tool`, listed with `fe_list_feature_flag_rules_tool` and toggled with `fe_toggle_feature_flag_rules_tool`. A single rule is retrieved with `fe_get_feature_flag_rule_tool`, changed with `fe_update_feature_flag_rule_tool` and removed with `fe_delete_feature_flag_rule_tool`. These tools come with Wingify, a plugin in the Claude marketplace for experimentation analysis and testing campaigns.